**Is there an example of a Claude Code plugin.json that uses every field, so I can see how they fit together?**

Yes. The manifest reference in the plugin-structure skill, part of the plugin-dev plugin in Anthropic's claude-plugins-official repository, has a "Complete Plugin" sample showing a full configuration with all features. It describes a made-up plugin called "enterprise-devops". The metadata comes first: `name`, `version`, `description`, `author`, `homepage`, `repository`, `license` and `keywords`. After those are the four component path fields, which tell Claude Code where a plugin's parts live: `commands`, `agents`, `hooks` and `mcpServers`.

```json
{
  "name": "enterprise-devops",
  "version": "2.3.1",
  "description": "Comprehensive DevOps automation for enterprise CI/CD pipelines",
  "author": {
    "name": "DevOps Team",
    "email": "devops@company.com",
    "url": "https://company.com/devops"
  },
  "homepage": "https://docs.company.com/plugins/devops",
  "repository": {
    "type": "git",
    "url": "https://github.com/company/devops-plugin.git"
  },
  "license": "Apache-2.0",
  "keywords": ["devops", "ci-cd", "automation", "kubernetes", "docker", "deployment"],
  "commands": ["./commands", "./admin-commands"],
  "agents": "./specialized-agents",
  "hooks": "./config/hooks.json",
  "mcpServers": "./.mcp.json"
}
```